Marcus pays for ads to bring visitors to his bicycle repair shop's booking site. Clicks keep arriving, bookings do not, and one afternoon showed a strange spike of visits that seemed to do nothing at all. He wants to know which of those paid visits are going nowhere.

Google Analytics Skills by PaidSync.ai, a Claude marketplace plugin, includes a skill for this named `ga4-paid-traffic-quality`. It finds paid traffic that Google Analytics 4 (GA4) shows as wasted. According to the listing, it goes through paid sessions by source, medium, campaign and landing page, looking for low engagement or no key events, the events marked in GA4 as results. It also looks for bot-like bursts, which is the category relevant to the afternoon spike, and for campaigns GA4 cannot name.

Marcus can supply his GA4 exports or work live through the bundled PaidSync connector.